**Why two Claude Code sessions on one Mac can read different Keychain entries**

Two Claude Code sessions on the same Mac can read separate Keychain entries, since the entry is keyed to the configuration directory that each session was given. File storage follows the same directory: `.credentials.json` is kept under it, and so is the fallback copy that Claude Code writes on macOS when the Keychain refuses a write. This behavior applies when an environment variable sets the directory, and that variable is `CLAUDE_CONFIG_DIR`.